Shape, stability, and audience are three open problems with tool results in the Model Context Protocol (MCP). A developer who finds that result fields blur format with destination, that a tool's result schema shifts between calls, or that different consumers need different data from one call is looking at these problems. All three make up the current focus of the MCP Core Primitives Working Group.